The User Profiles feature of Claude Platform lets requests be attributed to profiles, and its documentation is split by task. `how-user-profiles-work` explains who needs profiles. `attribute-requests` contains each SDK's code for creating a profile and attributing requests to it. `manage-profiles` contains the code for updating and deleting profiles. The overview at `https://platform.claude.com/docs/en/manage-claude/user-profiles.md` links to these pages.